**I have a scanned PDF on disk and want Claude to pull the text out, straight from my terminal. Do I need to base64 it myself first?**

No manual encoding is needed with `ant`, the Claude API command-line tool. Put a file reference (a quoted path starting with `@`) in the `data` field of a document block within the structured `--message` value:

```bash
ant messages create \
  --model claude-opus-5-6 \
  --max-tokens 1024 \
  --message '{role: user, content: [
    {type: document, source: {type: base64, media_type: application/pdf, data: "@./scan.pdf"}},
    {type: text, text: "Extract the text from this scanned document."}
  ]}'
```

The CLI reads `./scan.pdf`, base64-encodes the binary file automatically, and sends it to the Messages API together with the text instruction.